A product manager whose company already runs several agents is looking for ideas on what to build next. The plans of ABC Legal, a U.S.-based legal document delivery company with a growing fleet of Claude Managed Agents, give one example. As of Anthropic's August 17, 2026 customer story, its in-flight projects included a service photo reviewer, a PagerDuty triage agent, a daily KPI digest and expanded Tuner loops on existing agents. A Tuner is a weekly agent that drafts prompt or config changes for a human to review and merge.

The team was also identifying more "X-as-code" candidates, meaning parts of the business that can be moved into repositories. The candidates named were notification templates, event routing rules and dispatch logic. Once these are in a repository, agents can read them, reason about them and propose improvements.